# Worked Example: A First Setup of product-legal From a Project Folder

A product lawyer has installed the `product-legal` plugin from Anthropic's repository anthropics/claude-for-legal. It is her first legal plugin, and she starts its `cold-start-interview` skill from inside a project folder. The skill's instructions to Claude play out as follows.

**Config check.** No CLAUDE.md config exists yet, so the interview starts. Had the file carried `<!-- SETUP PAUSED AT: -->`, she would be offered a resume from that section. Bare `[PLACEHOLDER]` markers would bring a choice between starting fresh and resuming at the placeholders, and a fully populated file would mean skipping unless she passed `--redo`.

**Scope check.** Her working directory is a project, not her home directory. Claude is to warn her once that the plugin may be project-scoped and so able to read files only in that directory. She must then confirm: continue and move files into the folder, or pause and reinstall user-scoped as QUICKSTART.md describes. From her home directory, this check would be skipped silently.

**Company profile.** Nothing exists at `~/.claude/plugins/config/claude-for-legal/company-profile.md`, so Claude is to ask the company questions and write the shared profile per `references/company-profile-template.md`. The other legal plugins can later skip those questions. With an existing profile, a confirmed one-line summary would have replaced them.

**Calibration.** The seed docs are 10 past launch review documents from her tracker or Drive. Claude is to read them all, tabulate what really blocked against what shipped, and present that risk calibration table for her confirmation.